**Q: Which Zoom objects can I both read and write through the GraphQL beta? I mostly care about users, meetings and webinars.**

In GraphQL, a query reads data and a mutation changes it. According to the GraphQL reference in the Zoom plugin, a partner-built plugin in Anthropic's knowledge-work-plugins repository, Users is the only entity in the beta Zoom GraphQL API with full support for both queries and mutations. Meetings and Webinars are fully supported for queries, but their mutation support is only partial. In practice, you can read all three entities through GraphQL, while changes to meetings and webinars may not be fully covered, since not all REST endpoints are available in GraphQL yet.